**A three-hour program in AI-fluent research work**

A scientist with roughly 3 hours to spend, who wants an ordered path to working fluently with AI, can take a 40-lesson program on Claude Academy. Anyone hoping for a credential should know that no completion badge is awarded at the end. The program, which is labeled beta, is named AI Fluency for Scientists.